**Q: I gate programmatic tool calling on `server_tools.code_execution.supported` from Claude's Models API. A reviewer flagged it as wrong. Why?**

The reviewer is right, because that flag answers a different question. `server_tools.code_execution.supported` says whether the model accepts the code execution tool. Programmatic tool calling means that code Claude runs inside that tool can call the other tools in your request, and the top-level `code_execution` capability is what reports it. The two can disagree, as they do for Claude Haiku 4.5:

| Flag | Claude Haiku 4.5 |
| :--- | :--- |
| `server_tools.code_execution.supported` | `true` |
| `code_execution.supported` | `false` |

Your current gate would let Claude Haiku 4.5 through even though its executed code can't call your tools. Switch the check to `code_execution.supported`.